**Briefing for administrators: an organization's plugin in the user tier**

Claude Code runs plugin hooks in tiers: the organization's `prepend` tier, the `user` tier for plugins a person installs, and the organization's `append` tier. According to the README of the sec-default mod, an organization's own plugin can end up in the `user` tier. A copy from a remote marketplace (git, GitHub, npm) is there in a session where it does not prove against its install record and no list names it, or where managed settings don't declare that marketplace. A plugin that a version list turns on is there too. It then runs among a person's plugins, not ahead of them.

Such a plugin keeps its tools at `tool.register` through one exemption alone. The id the engine recorded, `<name>@<marketplace>`, must be one that managed `enabledPlugins` turn on, compared as NFC and then lower case. The name is everything before the id's last at-sign. These never match:

- a plugin loaded with `--plugin-dir`, which is always `<name>@inline`
- a same-named plugin from another marketplace
- a plugin whose name only folds to the organization's
- an id listed only in `prependPlugins` or `appendPlugins`

Two cautions apply. A person who registers their own marketplace under the organization's marketplace name gets an equal id and therefore the exemption, which gives that plugin what every plugin had before the hold existed. Setting `strictKnownMarketplaces` in managed settings closes this today, since it allows no other marketplace source.

Second, sec-default hears a plugin's id at the plugin's admission. If a load seats the mod afresh while other plugins stay seated, as a mid-session policy change can cause, the organization's plugin is refused its name until the session restarts.